**JSON and CSV results in the Redshift Data API compared**

A statement's output format is chosen at submission through the `ResultFormat` field, which is `JSON` by default and can be set to `CSV`. According to the redshift-api skill in Anthropic's claude-tag-plugins repository, that choice determines which Amazon Redshift Data API action retrieves the rows.

| | JSON | CSV |
|---|---|---|
| Fetch action | `GetStatementResult` | `GetStatementResultV2` (required) |
| Request | `{"Id": "...", "NextToken": "..."}` | The same request |
| Contents of `Records` | Arrays of typed fields | Chunks of CSV text |
| Paging | `NextToken` | `NextToken` |

A JSON response also supplies `ColumnMetadata` and `TotalNumRows`. Each value in a record is wrapped in a key such as `longValue`, `stringValue` or `isNull`:

```json
"Records": [
  [{"longValue": 42}, {"stringValue": "foo"}, {"isNull": true}]
]
```

A CSV response carries a top-level `"ResultFormat": "CSV"`, and each element of its `Records` has the form `{"CSVRecords": "<csv text>"}`. Chunks are about 1 MB each, a page holds up to 15 MB, and `NextToken` retrieves whatever remains.

`DescribeStatement` helps before a fetch. Its `ResultRows` field reads `-1` until the statement finishes, so that value is not a row count. When `HasResultSet` is `false`, as it is for DDL/DML such as INSERT, UPDATE and CREATE, there is nothing to fetch. For a batch submitted with `BatchExecuteStatement`, `GetStatementResult` needs the sub-statement's `Id`, which `DescribeStatement` lists under `SubStatements[]`.